A missing-key error crashes the cost panel of a brewery's label-copy generator, though only for internal test runs. Customer jobs, which all have a spending cap, display correctly. The panel parses `session.usage` events from Claude Managed Agents and expects every one of them to describe a limit.

The event echoes the session's `budget` only when one is set, so sessions without a cap have no budget to report. The parser should treat that field as optional and leave out the "limit" line in such cases.

Two other details matter for the panel. The token totals in `session.usage` are cumulative for the session, so a newer event replaces the earlier figure instead of adding to it. The `list_cost` field is an `{amount, currency}` object rounded to the nearest cent, so the code reads both members and should expect no sub-cent precision.